**How Claude works with Ahrefs analyses**

The Ahrefs plugin's listing in the Claude marketplace describes how Claude uses it: "Claude combines multiple Ahrefs analyses in a single conversation". The listing names three things that Claude does along the way. It asks clarifying questions, it cross-references data points, and it turns complex SEO (search engine optimization) metrics into what the listing calls "actionable insights".